**Q: I only wrote `"workflows": {"type": "enabled"}` on my Claude Managed Agents agent, yet it can still delegate to subagents. Why, when I never turned that on?**

Delegation is on unless you turn it off. With `multiagent.type` set to `"multiagent_20261001"`, both `workflows` (dynamic workflows, where the agent writes a program that runs many agents) and `subagents` (the agent delegating tasks itself) default to enabled. Only `advisor` defaults to disabled. Leaving `subagents` out at creation therefore leaves it on.

For an agent limited to dynamic workflows, disable delegation explicitly:

```json
{
  "multiagent": {
    "type": "multiagent_20261001",
    "workflows": { "type": "enabled" },
    "subagents": { "type": "disabled" }
  }
}
```

This applies to the Managed Agents beta (`managed-agents-2026-04-01`). On Amazon Bedrock, the `multiagent_20261001` type and advisor models aren't available.